**I run a wet lab and have never used an AI tool for anything. A colleague mentioned a Claude course for scientists, but I figure it's aimed at bioinformaticians. Would I be lost?**

You wouldn't. AI Fluency for Scientists (beta) on Claude Academy is written for working scientists in the life sciences, and that covers bench, computational and clinical researchers alike. It requires no AI experience.

The format also suits someone fitting it in between experiments. A lesson runs 2 to 7 minutes, and the majority are hands-on exercises that you carry out in Claude, so you learn by trying things rather than by reading about them.